**Plugin directory submission activity types**

`platform_plugin_directory_submission_created`, `platform_plugin_directory_submission_updated` and `platform_plugin_directory_submission_deleted` are activity types in the Claude Compliance API feed, `GET /v1/compliance/activities`. They log, respectively, the creation, update and deletion of a plugin directory submission on the API platform. A plugin directory submission is a request to list a plugin in the public plugin directory. All three values work with the `activity_types[]` filter.